A contractor joining a mobile app team pastes the key he was given into his shell, starts Claude Code, and every prompt comes back with a `401` reading `Invalid proxy server token passed`. That wording comes from LiteLLM, which the team runs as its LLM gateway, a proxy between Claude Code and the model provider.

A gateway `401` naming an invalid or unrecognized token has two possible causes: the credential isn't one the gateway issued, or Claude Code is sending it in a header the gateway doesn't read. He should check which variable his kind of credential needs, since a valid key in the wrong variable still fails. If the key turns out to have been revoked, it has to be regenerated at the gateway.